# Code review: a one-day dream report on Google Cloud

A teammate submitted this bash command for List Dreams, the beta endpoint that lists a workspace's dreams, running on Google Cloud (Anthropic managed). The stated goal is to list every dream created on 1 November 2026.

```bash
curl -G https://claude.googleapis.com/v1/projects/$ANTHROPIC_GOOGLE_CLOUD_PROJECT/locations/global/workspaces/$ANTHROPIC_GOOGLE_CLOUD_WORKSPACE_ID/invoke/v1/dreams \
    --data-urlencode 'created_at[gt]=2026-11-01T00:00:00Z' \
    --data-urlencode 'created_at[lt]=2026-11-02T00:00:00Z' \
    --data-urlencode 'statuses[]=pending' \
    -H 'anthropic-version: 2026-10-21' \
    -H 'anthropic-beta: dreaming-2026-04-21' \
    -H "Authorization: Bearer $(gcloud auth application-default print-access-token)"
```

**Approved: address and authentication.** The URL correctly names the project, the `global` location and the workspace, then ends in `/invoke/v1/dreams`. The bearer token from `gcloud auth application-default print-access-token` is right for this platform, and the version and beta headers match the documented example.

**Change requested: the status filter.** `statuses[]=pending` restricts the output to dreams with that one `BetaDreamStatus` value. The report is supposed to cover everything, so delete the line, since omitting the parameter returns all statuses. If a later report needs two or three statuses, write `statuses[]` again for each one.

**Change requested: archived dreams.** Nothing sets `include_archived`, so its default of `false` applies and archived dreams are skipped. Add `--data-urlencode 'include_archived=true'`.

**Comment: the edges of the window.** The timestamps are valid RFC 3339, which both time filters require. Neither bound includes its own instant, though: `created_at[gt]` means strictly after and `created_at[lt]` means strictly before. A dream created at exactly `2026-11-01T00:00:00Z` would be missing from this report, and also from a previous day's report that used the same instant as its upper bound. Set the lower bound a little earlier.